One question asked across multiple documents can produce many requests to `https://api.anthropic.com/v1/messages`, the Claude Messages API endpoint. That happens when the question is split into sub-questions and every sub-answer gets its own `POST`. A developer counting API traffic for such a query should expect several calls, not one. This pattern is visible in the log of LlamaIndex's `SubQuestionQueryEngine` in the Claude Cookbook's Python notebook "SubQuestionQueryEngine", published March 1, 2024, where Claude Opus 5.5 is the configured model and the documents are the Uber and Lyft 10-K filings for 2021.